A marketing coordinator named Tomás wants to learn some data analysis. He has no account on any learning site yet and would like to see what courses exist before committing to anything.

The DataCamp plugin for Claude fits this stage, because its catalog features need no sign-in. According to its marketplace listing, the plugin gives an AI assistant direct access to DataCamp's full catalog of courses, tutorials, projects, and exercises. There are three ways to use that access. Tomás can search by keyword, for instance a topic he is curious about. If a colleague sends him the ID of a particular course or exercise, he can look it up by that ID. He can also retrieve summaries on demand. Signing in only becomes necessary for the plugin's team admin features, which Tomás does not need.